**Giving a helper its own model, prompt and tools**

Suppose a code reviewer in a Claude Managed Agents (beta) session needs a different model, system prompt, tool set, MCP servers, or skills than the lead agent has. Create the reviewer as an agent first, then name it in the `multiagent` block of the lead agent's definition. An agent saved and listed this way keeps the configuration it was created with, and it is known as a predefined agent. The `predefined_agents` lists that hold such agents are part of the `multiagent_20261001` type, which Amazon Bedrock lacks.